**Reviewing a teammate's Java PR: it defines a `CalculateSum` class with two annotated `double` fields, `a` and `b`, for Claude's tool runner, and no name or schema anywhere. What tool definition comes out of that?**

Both pieces are derived from the class. The Java SDK's tool runner (beta) snake-cases the input class name to get the tool name, so `CalculateSum` turns into `calculate_sum`. It then generates the JSON schema from the fields, taking descriptions from the `@JsonClassDescription` and `@JsonPropertyDescription` annotations:

```json
{
  "name": "calculate_sum",
  "description": "Add two numbers together",
  "input_schema": {
    "type": "object",
    "properties": {
      "a": { "description": "First number", "type": "number" },
      "b": { "description": "Second number", "type": "number" }
    },
    "required": ["a", "b"],
    "additionalProperties": false
  },
  "strict": true
}
```

Four details matter for the review. Each `double` maps to type `number`, both fields appear in `required`, `additionalProperties` is `false`, and the tool is marked `"strict": true`, meaning strict tool use.